`add` is a Claude Admin API method of workspace members: `client.beta.organization.workspaces.members` in the Python SDK has `add`, `list`, `update` and `remove`. The accessor for organization members, `client.beta.organization.users`, lists the last three of those and no `add`. Invites to the organization are handled by a third accessor, `client.beta.organization.invites`, whose methods are `create`, `list` and `delete`.